The manager of a security operations group sees her analysts worn out by mid-afternoon and wants to pin down why before buying anything. Anthropic's Detection Platform Engineering team faced the same question before it built CLUE, its detection and response platform. The team asked itself what was draining its energy, what felt repetitive and what prevented impactful work. It found three answers: alert triage that could eat up hours before analysts could tell whether a threat was real, manual correlation across disconnected systems, and constant context-switching between query languages and interfaces. Anthropic's article on the team describes the familiar pattern as an analyst jumping between five or six tools, each with its own query language and mental model. For most teams, it says, simple investigations consume hours and complex ones can stretch across days.